**Two kinds of fixing in Cosmos by Harness: during review and after shipping**

Cosmos by Harness, a software factory platform powered by Claude, has two capabilities in which a problem leads to a fix. Its Claude Marketplace listing calls them "Review that follows through" and "Findings back to fixes". They differ mainly in when the problem shows up.

| | Review that follows through | Findings back to fixes |
|---|---|---|
| Stage | On a pull request (a proposed code change) | After code ships |
| What prompts a fix | A reviewer comments, or a check fails | A vulnerability, failed test or regression turns up |
| Response | An agent fixes it on the same pull request | Cosmos prepares a correction |
| Other stated behavior | Every pull request gets a substantive first-pass review | The correction is verified against the required checks |

Both capabilities belong to a product whose agents respond to events. The listing says that agents wake on events such as a pull request opening or a ticket being assigned, carry out the work, and involve the customer's engineers only at checkpoints that the customer sets.

Checks appear in both columns. A failing check is one trigger for a fix during review, and the required checks are what a correction is verified against after shipping. Under the capability that the listing calls "Human in the loop", the customer decides which checks must pass. The customer also decides what agents may change and where a person approves.